**Before setting up EFS**

To begin with Enterprise Frontier Safeguards (EFS, beta) on Claude Platform on AWS, you need the Admin role in the Claude Console, EFS access for your organization, and IAM permissions for your IAM principal. For the role, open the **Claude Platform on AWS** service page in the AWS Console, select **Admin**, and click **Sign in**. Do this before following Claude Console links, since each link opens in the Anthropic organization your browser is signed in to.